**Q: Where does Claude Code store what it remembers automatically? I checked my CLAUDE.md and can't find any of it.**

You won't find it there, because auto-memory is kept separately from `CLAUDE.md`. Auto-memory is the Claude Code feature that automatically saves preferences, corrections, and patterns between sessions, and it writes its memories to this location:

```
~/.claude/projects/<project>/memory/
```

There is one such directory per git repo root. The two `CLAUDE.md` files, the user-level `~/.claude/CLAUDE.md` and the project-level `./CLAUDE.md`, are ones you maintain by hand. To configure Claude Code's built-in memory system, run `/memory`.